The `aud` (audience) claim of an Okta access token is validated by Anthropic against one fixed value, `https://api.anthropic.com`, during Workload Identity Federation with the Claude API. The claim comes from the audience setting on the Okta custom authorization server. Set that audience to `https://api.anthropic.com`, and the access tokens the server issues carry the expected `aud` claim.